`session.status` and `session.usage` are fields on the object that `client.beta.sessions.retrieve` returns for a Claude Managed Agents (beta) session. They report the session's status and its usage, and the call needs the session's ID, for example `"sesn_011CZxAbc123Def456"`. A related TypeScript SDK method, `client.beta.sessions.list()`, lists sessions and works without any arguments.

```typescript
const session = await client.beta.sessions.retrieve("sesn_011CZxAbc123Def456");
console.log(session.status, session.usage);

const sessions = await client.beta.sessions.list();
```